**It used to bug me that Claude Code flagged a `git grep` with zero hits as a failed command. Has that been sorted out?**

Yes. Claude Code 2.1.144 cut down on spurious tool errors during search in two ways. First, a "no matches" result, meaning exit code 1, from `egrep`, `fgrep`, `git grep` or `git diff` is no longer reported as a command failure. Second, viewing a file with `head` or `tail` now satisfies the read-before-edit check, the check that a file has been read before it is edited. The exit-code change is listed for those four commands specifically.